Logs for a school's homework-submission connector show the same opening request from Claude twice, with identical file details. The developer is tempted to cache the first answer and replay it.

Duplicates are expected here. In Claude's file transfers, based on the experimental MCP File Uploads and Downloads extension (`io.modelcontextprotocol/files`), an upload takes two calls of the tool. The first call carries the file's name, type, size and digest, and it can arrive more than once.

The MCP server should not replay a cached reply. Each time the first call arrives, it responds with a new upload target, the URL where Anthropic's servers send the bytes, and a new `requestState`, the string that Claude sends back unchanged on the second call. The developer drops the cache and issues fresh values for every first call. Breaking changes to the extension are expected.